A dance teacher testing a studio's new video overlay asks the developer whether her own picture can be flipped like a mirror, since that is how she is used to watching herself move.

Zoom Apps SDK camera mode, which overlays graphics on the user's camera feed, has an option for this. Passing `cameraModeMirroring: true` to `zoomSdk.drawParticipant` mirrors the video for self-view. The Zoom plugin in Anthropic's knowledge-work-plugins repository notes that the option requires v5.13.5 or later and that it does not apply to immersive mode, which controls the whole meeting view.

The plugin's quick start sets it while drawing the user's video as the background layer:

```javascript
await zoomSdk.drawParticipant({
  participantUUID: myUUID,
  x: 0, y: 0,
  width: rtWidth, height: rtHeight,
  zIndex: 1,
  cameraModeMirroring: true  // v5.13.5+ — mirror for self-view
});
```

In this call, `rtWidth` and `rtHeight` are the dimensions of the virtual camera frame.